`workflows.predefined_agents` names existing agents that the threads of a dynamic workflow run may run in Claude Managed Agents (beta). A thread is a context-isolated event stream with its own history. Each agent on the list runs with its own configuration, the same way a roster agent does when the coordinator delegates to it. One kind of agent is ineligible: an agent with `multiagent` set, whichever of the two types it uses, can't be listed here by another agent and can't be rostered by one either.